**Q: To pre-approve my Claude Agent SDK custom tool, I just put `"get_temperature"` in `allowedTools`, correct?**

The bare tool name isn't what goes there. `allowedTools` (`allowed_tools` in Python) takes the fully qualified name, which follows the convention `mcp__{server_name}__{tool_name}`. The `{server_name}` part is the key you give the server in `mcpServers` (`mcp_servers` in Python). A tool called `get_temperature` on a server registered under the key `weather` is therefore `mcp__weather__get_temperature`:

```typescript
mcpServers: { weather: weatherServer },
allowedTools: ["mcp__weather__get_temperature"]
```

Watch for keys with characters such as `.` or spaces, because those are replaced with `_` when you write `{server_name}`. Under the key `my.weather`, the same tool is written `mcp__my_weather__get_temperature`.